The policy-diff skill in Anthropic's claude-for-legal repository lets a user exclude a policy section, requirement or category from its comparison of a regulation with policies. Claude is told to comply, since the user owns the scope, but to flag the exclusion loudly and permanently above the header:

```
⚠️ SCOPE LIMITATION: Section [X] excluded at user request. This diff does not reflect the full policy. Gaps in the excluded area are NOT identified.
```

The banner is carried to every downstream artifact.